A user reviewing a diff in Claude Code's manual mode, where Claude asks before editing files, picks a response according to intent. To turn the proposed change down and give a reason, the choice is "No." To accept only the change on screen, the choice is "Yes." To stop approving file edits one by one until the session ends, the option is "Yes, and don't ask again for edits," which covers file edits for that session.